A nursing instructor works through a tutorial inside a Claude chat and reaches a hands-on practice step. She wants to know whether she can do it where she is, and why the video earlier sent her somewhere else.

With the Claude Academy connector, which brings Anthropic's free learning site into Claude, items can appear as an interactive card in the chat. Most exercises run inside that card, but only in recent versions of the Claude desktop app, or in recent versions of Chrome on a computer. If she is on one of those, she can likely complete the exercise in place. Some content always leaves the card: videos, quizzes, quick checks, and members-only lessons open outside it. That explains the video, and she should expect the same when she reaches a quiz.